**Two invalid attempts at an expiring message**

Both of these entries try to make text expire in a Claude Messages API request, and both are rejected:

```json
[
  { "role": "user", "clear_at": "next_user_message", "content": "Be brief." },
  { "role": "system", "clear_at": "next_turn", "content": "Be brief." }
]
```

The first has the wrong role and draws `clear_at is only permitted on role 'system' messages`; an assistant message would draw the same. The second has an unrecognized value and draws `Input should be 'next_user_message' or 'never'`. A valid turn-scoped message combines `role: "system"` with `clear_at: "next_user_message"` and the beta header `mid-conversation-system-clear-at-2026-08-21`.